With her spring campaign research finished, a brand manager named Hannah is tidying up the services she linked to claude.ai. QuickDesign is one of them, and she wants to withdraw the access she granted a few weeks ago.

When she added QuickDesign's remote MCP server as a custom connector and clicked **Allow** on the OAuth consent screen, claude.ai was issued a token. The QuickDesign skill says a user can revoke these tokens at any time, and it gives two places to do so:

- from QuickDesign account settings, or
- by removing the connector in claude.ai, where connectors are added under **Settings** → **Connectors**.

Either route is open to Hannah. The tokens in question are scoped to `aud: 'mcp'` and are distinct from her regular CLI and web JWTs. To connect again later, she adds `https://app.quickdesign.io/api/mcp` as a custom connector.